Near-threshold handling in a measured latency search, which weighs latency changes to a Claude API workload on an eval, depends on the threshold. For the quality bar, a point estimate within the noise is measured again in another pass, and it is reported as undecided if it remains inside the noise. For the cost limit per task, a cost within the noise of the limit simply counts as within the limit.